**Should the Opus advisor checkpoint go in our base template?**

*We're standardizing system prompts for all our agents, several of which run `claude-opus-5` with the advisor tool. Can I include the checkpoint everywhere, just in case?*

Leave it out of the template. The checkpoint, which requires a consult with the stronger advisor model before the first state-changing action and on design, architecture and risk questions, is a targeted fix for the advisor tool (beta, Claude API). Opus executors typically call at an appropriate rate unprompted. In Anthropic's testing, a close variant caused over-calling on tasks that needed no upfront planning and came out roughly flat on a mixed workload. Add it to an agent only after you have observed Opus bypassing the advisor on tasks where a consult would have helped.